Marta does bookkeeping for several small shops and uses Claude Desktop with a Model Context Protocol (MCP) server that a friend built to read her ledgers. One morning the ledger tools stop responding. Her friend says the server works on his machine and asks what the application itself sees.

The answer lies in the client's developer tools. An MCP client is the application that connects to a server, and most MCP clients, Claude Desktop among them, expose logs and connection state. Those show the application's side of the link. Marta can check the server's status in Claude Desktop by clicking the plus icon in the chat input and finding the server under **Connectors** or **Plugins**. Client developer tools sit alongside two other debugging aids, the MCP Inspector and server logging. For another client, its own documentation explains where to look.